**I'm writing one wrapper that counts Claude tokens on several clouds. Are there headers I can hard-code once?**

Two headers are shared. The curl examples for the Claude API beta count_tokens endpoint on Amazon Bedrock, Claude Platform on AWS, Google Cloud (Anthropic managed) and Microsoft Foundry all include these lines:

```bash
-H 'Content-Type: application/json' \
-H 'anthropic-version: 2026-10-21'
```

Authentication is what varies among those four, so keep it per platform. One platform falls outside the pattern: the Google Cloud (Google managed) example sends no `anthropic-version` header and places `"anthropic_version": "2026-10-21"` in the JSON body.